`created_at.gte` sets an inclusive lower bound on message creation time in Get chat messages, the Claude Compliance API endpoint that returns one Claude Enterprise chat. It is one of eight combinations: either `created_at` or `updated_at`, followed by `gt`, `gte`, `lt` or `lte`. A separate `order` parameter, `asc` or `desc`, picks the direction.

```bash
curl --fail-with-body -sS -G \
  "https://api.anthropic.com/v1/compliance/apps/chats/claude_chat_01H5CWunD7RpVJ5bHa8RCkja/messages" \
  -H "x-api-key: $ANTHROPIC_COMPLIANCE_ACCESS_KEY" \
  -H "anthropic-version: 2026-10-21" \
  --data-urlencode "created_at.gte=2026-04-10T08:00:00Z" \
  --data-urlencode "order=asc"
```